**Q: During a Zoom meeting I noticed a small icon telling me an app had access to content. What is that, and which versions show it?**

That is likely the Active Apps Notifier, abbreviated AAN. As the Zoom plugin's zoom-oauth skill describes it, AAN is an in-meeting Zoom feature that shows which apps have real-time access to content. It appears as an icon with a tooltip, and it displays three things: information about the app, the type of content the app is accessing, and the account that approved it. The skill lists support in Zoom client 5.6.7+ and in Meeting SDK 5.9.0+.